# Decision Guide: Choosing the Canonical URI for an MCP Server

In Model Context Protocol (MCP) authorization for HTTP-based transports (specification version 2026-07-28), a client names its target server in the `resource` parameter by using the server's canonical URI. That term means the resource identifier of RFC 8707 Section 2, aligned with the `resource` parameter in RFC 9728. The following questions settle the form.

**Does the URI have a scheme?** It needs one. `mcp.example.com` is invalid because the scheme is missing, while `https://mcp.example.com` is valid.

**Does it contain a fragment?** Remove it. `https://mcp.example.com#fragment` is invalid for that reason.

**May it include a port?** Yes. `https://mcp.example.com:8443` is a valid canonical URI.

**How much path belongs in it?** Clients SHOULD supply the most specific URI that they can for the MCP server they intend to access, following the guidance in RFC 8707. `https://mcp.example.com/mcp` is valid. So is `https://mcp.example.com/server/mcp` when the path component is necessary to identify an individual MCP server.

**Should it end in a slash?** Usually not. RFC 3986 treats `https://mcp.example.com/` and `https://mcp.example.com` as technically valid absolute URIs, but implementations SHOULD consistently use the form without the trailing slash for better interoperability. The exception is a resource for which the trailing slash is semantically significant.

**Which letter case applies?** The canonical form has a lowercase scheme and a lowercase host. On the receiving side, implementations SHOULD accept uppercase scheme and host components for robustness and interoperability.

| Candidate | Verdict |
| - | - |
| `https://mcp.example.com/mcp` | Valid |
| `https://mcp.example.com:8443` | Valid |
| `mcp.example.com` | Invalid, no scheme |
| `https://mcp.example.com#fragment` | Invalid, has a fragment |